**Q: What questions can I give Chat users so they actually evaluate Claude's answers?**

Anthropic's curriculum for Claude's Chat includes a Discernment check, a prompt to evaluate Claude's output, for each of three feature levels. At the Basic level (iteration, model selection, file uploads, web search), users ask whether the response is actually usable or needs another turn. The Middle level covers Artifacts, thinking and effort, and connectors, and there users read the thinking to see whether the reasoning holds or Claude just sounded confident. For the Lasting level (Projects, custom instructions, memory), the question is whether the Project is feeding Claude the right context or just more context. Close each session with the check that matches the features you taught.